# A rule that is off but still written in a Claude Code settings file

Sometimes Claude Code manages to disable a rule for the time being yet fails to erase it from the file where it is stored. The rule then stays listed until you take it out. Open whichever settings file contains that rule and delete the entry. You can recognize this situation by the wording `Turned off <rule> for now, but couldn't delete it from the settings file`, where `<rule>` is replaced by the rule in question.